**Searching the whole tunnel client log**

A time-filtered log can hide the evidence that an MCP tunnel in Claude Enterprise is full, because the telling message appears only in about the first minute after a tunnel client starts waiting. Drop `--since` and read the log unfiltered. On Helm, if the entry you find is an old one and its pod lists `2/2` in the `READY` column, there is nothing to fix. The message to look for is `relay reports this tunnel at capacity`.